**A model picker with a shared effort setting**

*My macOS app lets users choose among Claude models, and I want one effort slider for all of them. Safe?*

Not as a single fixed range. Claude has five effort levels (`low`, `medium`, `high`, `xhigh`, `max`), but a given model may accept only some of them, and some models don't accept effort at all.

In Claude for Foundation Models, the Swift package in beta for OS 27, each `ClaudeModel` value declares which of the five levels its model takes, if any. The level you set, for example through `fixedEffort:` on `ClaudeLanguageModel`, has to be among the declared ones. Offer only the levels that the selected model accepts. If no effort is sent, the API applies that model's default level, which differs by model.